In her spreadsheet of eval runs for a Claude-powered real-estate listing writer, a developer fills the model column by copying the name from her config file. She is about to compare prompt variants across many rounds, and that column only records what she asked for.

To verify what served the requests, she runs one smoke case, a single quick test through the eval, and reads `model` from the response rather than from the config. The response tells her which model handled the call. The check matters because silent server-side substitution invalidates every comparison: a score difference she credits to a prompt edit could come from a different model answering. It is one of the checks that must pass before round 1 of hill-climbing on a fixed eval.